**Q: A friend told me Claude can design things I could actually print. What is that, exactly?**

Your friend is describing Claude 3D Builds, which is in beta on Pro, Max, and Ultra plans. It is a type of artifact meant for designing physical objects with Claude. You explain what you want to make, and Claude produces a 3D model from that description. The model isn't fixed once it appears: you can change it, test it, and export it for 3D printing. A typical request would be a headphone hook that clips onto a 25 mm desk, printed in PLA.